**Edited `plugin.json`, yet the API shows another display name**

For a Git-synchronized plugin in Claude Enterprise, the plugin's own `plugin.json` may not match what the Plugins API returns. The file that lists the marketplace's plugins, `marketplace.json`, has an entry for the plugin; it determines `name` and is able to supply `displayName`, `description`, and `version` too. Check that entry when values disagree. The declared values surface in the API as `display_name`, `description`, and `manifest_version`, and each one reads `null` if it was never declared.